**Q: New to this. What credentials do I need for Claude Platform on AWS, and is it the same as for Bedrock?**

Claude Platform on AWS gives you two choices: AWS IAM, with requests signed using SigV4 (AWS's request-signing method), or a Claude Platform on AWS API key.

Amazon Bedrock shares the first option but has a different key type. Its `bedrock-mantle` and `bedrock-runtime` endpoints both authenticate with AWS IAM (SigV4) or an Amazon Bedrock API key. So IAM with SigV4 is available on both products, while the API key option is named for each product: a Claude Platform on AWS API key on one side and an Amazon Bedrock API key on the other.